The `system.message` event type lets an integration append privileged system-level context in Claude Managed Agents (beta). Its reach is not limited to a single exchange: the context applies to the turn that it accompanies and to all subsequent turns. Model support is the condition to check, since only some models accept the event. When the primary model is unsupported, the API rejects `system.message` with `model_does_not_support_mid_conversation_system`.